# True or false: edge cases in a Claude orchestration agent

These statements test `ModeAgent`, the agent loop in Anthropic's Python orchestration mode example (Claude API, `claude-opus-5-6`). It toggles default subagent fan-out with mid-conversation system messages, which need a supporting model and platform. `MODE_ENTER` is the full mode text, `MODE_REFRESH` a one-line reminder and `MODE_EXIT` the exit notice.

```python
agent = ModeAgent(MODEL)
agent.set_mode(False)
print(agent.turn("Hello"))
```

**1. This code sends `MODE_EXIT`.** False. The mode was never announced, so no exit is flagged.

**2. After an announced mode, `set_mode(False)` contacts the model at once.** False. The notice waits for the next user turn. Calling `set_mode(True)` before then withdraws it, and passing the current value has no effect.

**3. Re-enabling the mode after the exit notice went out sends `MODE_REFRESH`.** False. The exit marks the mode unannounced, so `MODE_ENTER` is sent in full and the refresher counter returns to zero.

**4. A `pause_turn` stop reason ends the turn.** False. The loop keeps the assistant content in `messages` and sends the conversation again.

**5. A `max_tokens` stop with no `tool_use` block returns text.** True. Tool handling needs a stop reason of `tool_use` or `max_tokens` plus at least one call; otherwise the text blocks are concatenated and returned.

**6. The loop can run forever.** False. After `MAX_MAIN_TURNS` iterations it returns "(hit the main loop turn limit before finishing)".

**7. The `Workflow` tool accepts `subtasks` as one string.** True. `run_workflow` receives `block.input.get("subtasks", [])`, and `normalize_subtasks` accepts an array, a JSON-encoded array or newline-separated text. With no non-empty string left, the error result is "Workflow error: no usable subtasks were provided."